`/corporate-legal:tabular-review`, part of the M&A module in Anthropic's Corporate Counsel Plugin, reviews a set of documents against a typed column schema. The resulting table has one row per document and one column per data point, and every cell is cited to its source. Output can be `.xlsx`, `.csv` or markdown. The review also feeds material-contract-schedule, the plugin's skill for building a disclosure schedule.

```
/corporate-legal:tabular-review
```